**Two relationships between the same pair, each with a direction**

An investigative journalist maps links that Claude extracted from her documents. Her home-made table keeps one unlabelled link per pair, so she cannot record two different relationships or tell who acted on whom.

The Claude Cookbook knowledge graph guide loads relations into a NetworkX `MultiDiGraph` in Python, for two reasons. Two entities can be connected by several distinct predicates, such as "launched from" and "operated by". Direction also matters: "Armstrong commanded Apollo 11" is a different edge from "Apollo 11 commanded Armstrong".

Before loading, each endpoint is rewritten to its canonical name through `alias_to_canonical`, the alias map from entity resolution:

```python
import networkx as nx

G = nx.MultiDiGraph()
for r in raw_relations:
    src = alias_to_canonical.get(r["source"])
    tgt = alias_to_canonical.get(r["target"])
    if src and tgt and src != tgt:
        G.add_edge(src, tgt, predicate=r["predicate"], source_doc=r["source_doc"])
```

`raw_relations` is the list of extracted relations. The guide adds the nodes first.